Real-estate listings are the raw material for a home-search agent that runs on `claude-opus-5-6`. Its developer wants Claude to work within a set number of tokens per search and plans to measure spending by the size of each request body.

Request size is the wrong yardstick for task budgets, the Claude Platform feature that fits this goal. A task budget is an advisory token allowance for a full agentic loop, set as `task_budget` inside `output_config`. It counts what Claude sees: thinking, tool calls, tool results and text. The size of the payload the client sends is not what gets counted.

```python
output_config = {
    "effort": "high",
    "task_budget": {"type": "tokens", "total": 64000},
}
```

This Python dictionary goes into `client.beta.messages.stream` along with `betas=["task-budgets-2026-03-13"]`, because the feature is in beta. Claude can occasionally exceed the figure, so `max_tokens` remains the enforced limit on each request.